An application built on the Claude Agent SDK may want its ordinary subagents to keep working while ruling out forks, the subagents that begin with a copy of the current conversation. From Claude Code v2.1.302, Claude can launch forks with nothing configured. One entry blocks that type alone: pass `ClaudeAgentOptions(disallowed_tools=["Agent(fork)"])` in Python, or add `disallowedTools: ["Agent(fork)"]` to the options object in TypeScript. This entry is the `Agent(fork)` deny rule.